The setup request of the Claude Tag API, Set Up Slack Channel, can also target a channel that is already set up. In that case it works like an update, and any errors it returns are an update's errors. If the API refuses the request, the channel keeps what it had stored, apart from the reply mode exception after a `409`. The Claude Tag API is in beta and available to Claude Enterprise organizations only.